**Does allowing `Bash` mean every shell command in my `claude -p` job runs unchecked?**

No. Listing `Bash` in Claude Code's `--allowedTools` flag, which names tools that Claude can use without a permission prompt, lets Claude run most shell commands without asking. That covers most commands, not all of them.

```bash
claude -p "Find and fix the bug in auth.py" --allowedTools "Read,Edit,Bash"
```

The permission mode, which is the baseline for the whole session, also matters. In auto mode and plan mode, a classifier model can review shell commands first, even with `Bash` on the list. A job that passes `--permission-mode auto`, for example, can still have its commands reviewed before they run.